**`SDKControlRequestProgressMessage` (TypeScript Agent SDK)**

`SDKControlRequestProgressMessage` is a member of the `SDKMessage` union that reports progress on a long-running control request sent by your client. It has `type: "system"`, which other messages share, so identify it by `subtype: "control_request_progress"`. The `request_id` field ties the message to the request it describes, and `status` holds one of two values, `"started"` or `"api_retry"`. The message requires Agent SDK v0.3.203 or later.

```typescript
if (message.type === "system" && message.subtype === "control_request_progress") {
  console.log(message.request_id, message.status);
}
```